Mei maintains an internal dashboard of organization activity for a retail chain, and she wants a banner that shows whenever an administrator changes the switches that her data source depends on. Today she learns about such changes only from chat messages.

The compliance activities feed (`GET /v1/compliance/activities` in the Claude API) reports on its own settings. An `org_compliance_api_settings_updated` activity (object `OrgComplianceAPISettingsUpdated`) records an update to the organization's compliance API settings. Two fields describe the state after the change: `compliance_api_enabled` says whether the compliance API is enabled for the organization, and `compliance_api_logging_enabled` says whether compliance activity logging is enabled. Both are optional and can be a boolean or null, so Mei's code must handle `true`, `false`, null and a missing field. She selects these records by passing the type in `activity_types[]`.